**Printing a cost figure from a Node script**

Sam, a freelance web developer, has been estimating the cost of an onboarding script by counting tokens in a spreadsheet. He'd rather see a dollar figure in the terminal on every run.

The TypeScript Claude Agent SDK already calculates one. Sam imports `query` from `@anthropic-ai/claude-agent-sdk`, iterates over the message stream, and prints `total_cost_usd` whenever a message of type `"result"` arrives. This example uses single message input mode:

```typescript
import { query } from "@anthropic-ai/claude-agent-sdk";

try {
  for await (const message of query({ prompt: "Summarize this project" })) {
    if (message.type === "result") {
      console.log(`Running total: $${message.total_cost_usd}`);
    }
  }
} catch (error) {
  console.error(`Session ended with an error: ${error}`);
}
```

The try/catch is there because a single-shot `query()` throws after yielding an error result. A call can yield several results, each a running total, so the last nonzero value is the one to keep. It is a client-side estimate, not authoritative billing data.